A head of onboarding at a company selling a Claude-based coding agent notices that clients stall whenever they must configure their own cloud resources. She wants to offer Anthropic's no-retention option with as little client work as possible.

Zero data retention with Enterprise Frontier Safeguards (EFS ZDR) has an option for this, called "You manage." The company building on Claude stores safety data and reviews Safety Cases on its customers' behalf. A Safety Case is a potential risk flagged by automated safety monitoring. Anthropic says this arrangement means less setup for each customer.

Two consequences should be explained to clients. The building company's team can access the flagged inputs and outputs. And with this option the building company is the party that has EFS ZDR, whereas the customer has it under the other option, "Your customer manages." Both company and customer need to be eligible.